An engineering manager, Tobias, is writing an on-call guide for a team that runs custom Zoom video sessions on Linux. He needs to know what to check first and what comes next.

The Zoom plugin for Claude, in Anthropic's knowledge-work-plugins repository, includes a Video SDK Linux 5-Minute Preflight Runbook for use before deep debugging. It has eight numbered parts, in this order:

1. Confirm the integration surface (Video SDK, not Meeting SDK).
2. Confirm the required credentials.
3. Confirm the lifecycle order.
4. Confirm event and state handling.
5. Confirm cleanup and upgrade posture.
6. Run quick probes.
7. Use the fast decision tree, which maps symptoms to likely causes.
8. Consult the source checkpoints, which list official docs and raw docs.

Tobias can copy this sequence into his guide. The first five parts are confirmations, and the last three cover probing, diagnosis and references.